**Three ways to answer an MCP server on Bedrock**

Accepting, declining and canceling are the three possible answers to an MCP (Model Context Protocol) server's request in a Managed Agents session on Amazon Bedrock. The beta API gives each a type: `BetaManagedAgentsBedrockMCPElicitationAccept`, `BetaManagedAgentsBedrockMCPElicitationDecline` and `BetaManagedAgentsBedrockMCPElicitationCancel`. Together they are the variants of the elicitation response type, `BetaManagedAgentsBedrockMCPElicitationResponse`.